**Six months from now, how will anyone know who's responsible for the Agent Skill I'm about to release?**

They will know if you finish the deploy step, which has two parts. First, upload the Skill through the Skills API (`/v1/skills`) to give it workspace-wide access. Second, document it in your organization's internal registry, a catalog that you maintain yourselves.

At deployment, the registry entry records three things: purpose (the workflow the Skill supports), owner (the team or individual responsible for maintenance), and version (what is currently deployed). The owner field answers your question. Deploy is the fourth of six lifecycle steps, so security review and testing should already be complete before you upload.